**Measuring skill invocations and messages in Claude Science**

Skill invocations in Claude Science sessions are totaled per member, and activity from the Claude Science plugin in Claude is included in skill counts; the field is `skills_used_count`. Messages sent in Claude Science sessions are tallied too, but message counts reflect only the now-closed standalone app; that field is `message_count`. Both belong to the `science_metrics` object that Enterprise-plan organizations get from the Claude Enterprise Admin API:

```
GET /v1/organizations/analytics/users
```